**Failing tests come before implementation**

A requirement that tests fail before any implementation is written sets the order of work in one Claude Code plugin's approach to test-driven development. This cycle goes by the name "red-green-refactor", and the plugin that enforces it, according to its entry in the Claude marketplace, is Superpowers. The same entry counts test-driven development among the plugin's composable skills.